One cause, a nonexistent or deleted ID, lies behind both 404 messages that the Claude Compliance API uses for text project documents, whose IDs look like `claude_proj_doc_...`. Project files are outside this error. Asking for the document's content or metadata yields:

```text
No project document found with the provided id.
```

Calling `DELETE /v1/compliance/apps/projects/documents/{document_id}` yields:

```text
No project document found with the provided id, or it has already been deleted.
```